Hélène teaches a media studies class and is building a slide on how consumer AI assistants spread across regions in 2024. She remembers that Anthropic's assistant reached both Europe and Canada that year but cannot recall which came first.

The products in question are Claude.ai and the Claude iOS app. Anthropic launched them in Europe in May 2024 and then in Canada in June 2024, according to a reference answer in the Claude Cookbook guide to retrieval augmented generation (RAG), published in July 2024. Europe came first, and Canada followed the next month.

On her slide, Hélène can place Claude.ai and the Claude iOS app under May 2024 for Europe and under June 2024 for Canada. Both entries record past launches.